An experimental subtitle translator is joining a film festival's platform, where a program-guide writer already calls Claude in production. The newcomer should have different access, but the quickest edit appears to be widening the existing configuration so that it admits both programs.

Workload Identity Federation with Idira Secure Workload Access (SWA) calls for one federation rule for each Anthropic service account. A rule matches a workload's SPIFFE ID and targets the service account that the workload acts as. A workload with different access gets a new rule and a new service account, and the existing rule stays narrow.

For the translator, create a service account and a rule whose `subject_prefix` is the translator's full SPIFFE ID and whose `target` names the new `service_account_id`. Then set `ANTHROPIC_FEDERATION_RULE_ID` and `ANTHROPIC_SERVICE_ACCOUNT_ID` on the translator to the new IDs, alongside `ANTHROPIC_ORGANIZATION_ID` and `ANTHROPIC_WORKSPACE_ID`.